Three pull requests landed on the same morning for a ferry-ticketing chatbot built on the Claude API. One streams replies, one shortens what the bot writes, and one moves to a different model. The reviewer wants to know how worried to be about each.

Latency levers on the Claude API are sorted by what they put at risk, and each pull request falls into a different kind. Streaming is a request and display setting: like caching and thinking display, it aims to shorten the wait, or the visible part of it, without changing what the model can do. Shorter replies are a loop and output change, which alters what the model sees or writes. Switching models is a tradeoff, exchanging dollars, capability or answers for seconds.

All three still run through the eval, the team's test set of passenger questions, before merging.